Stopping partway through a Claude stream in Java and then asking for the assembled message produces an exception. Code that quits reading early, or that requests the result before the events are all consumed, runs into this. The throwing call is `message()` on the Claude Java SDK's `MessageAccumulator`, the helper that builds a final message from stream events, and it needs the stream read to the end first.

```java
// only after every event of the stream has been read
Message message = accumulator.message();
```